# Worked example: reviewing one deployment from `anthropic_beta_deployments`

An engineer uses the Anthropic Terraform provider (public beta) to review a Claude Managed Agents deployment. The `anthropic_beta_deployments` data source returns deployments in the read-only `items` list, and this configuration fetches one item:

```hcl
data "anthropic_beta_deployments" "review" {
  max_items = 1
}

output "deployment" {
  value = data.anthropic_beta_deployments.review.items
}
```

**Which code is checked out?** The engineer finds a `github_repository` entry in `resources` and reads its `checkout`. This attribute has two nested forms: `branch`, whose `name` string is a branch name, and `commit`, whose `sha` string is a full commit SHA. Here the `commit` form is filled in, so that commit is the one checked out.

**What is the agent told about its memory store?** A `memory_store` entry has an `instructions` string, the per-attachment guidance on how the agent should use that store. The text goes into the memory section of the system prompt and can be at most 4096 characters long.

**When does it run?** `schedule.cron.expression` reads `"0 9 * * 1-5"`. The five POSIX fields are minute, hour, day-of-month, month and day-of-week, so this means weekdays at 9am. A last field of 0 or 7 would mean Sunday, as the 0-7 range gives Sunday both numbers.

**Has it run?** `schedule.cron.last_run_at` is null, although a colleague ran the deployment by hand. That is consistent: manual runs do not update the attribute, and it stays null until a scheduled run completes. After that it records when the most recent scheduled run actually started, and archiving the deployment preserves it.